**`ANTHROPIC_AWS_WORKSPACE_ID` and `ANTHROPIC_AWS_API_KEY`**

`ANTHROPIC_AWS_WORKSPACE_ID` is required when Claude Code connects to Claude Platform on AWS, and its value is sent on every request as the `anthropic-workspace-id` header. `ANTHROPIC_AWS_API_KEY` holds a workspace API key generated in the AWS Console. Claude Code sends that key as `x-api-key`, and it takes precedence over AWS SigV4. The values below are placeholders.

```bash
export ANTHROPIC_AWS_WORKSPACE_ID="your-workspace-id"
export ANTHROPIC_AWS_API_KEY="your-workspace-api-key"
```